**Code review: one-shot tool handling in the Anthropic Java SDK**

The submitted code uses the beta Messages API. `createParamsBuilder` is a beta `MessageCreateParams.Builder`, and `callTool` runs the requested tool and returns a result object.

```java
BetaMessage response = client.beta().messages().create(createParamsBuilder.build());

List<BetaContentBlockParam> toolResults = response.content().stream()
    .flatMap(contentBlock -> contentBlock.toolUse().stream())
    .map(toolUseBlock -> BetaContentBlockParam.ofToolResult(BetaToolResultBlockParam.builder()
        .toolUseId(toolUseBlock.id())
        .contentAsJson(callTool(toolUseBlock))
        .build()))
    .toList();

createParamsBuilder.addUserMessageOfContentBlockParams(toolResults);
response = client.beta().messages().create(createParamsBuilder.build());
```

**Keep: extraction and packaging.** Streaming `contentBlock.toolUse()` over the content gathers the tool calls correctly. Each result is passed as an object to `contentAsJson`, labeled with the call's `id()`, and wrapped by `BetaContentBlockParam.ofToolResult`. Collecting them into one user message is also right.

**Change: Claude's turn is missing.** Call `addMessage(response)` before adding the results, and pass the response unmodified so that any thinking blocks stay in it.

**Change: only one round is handled.** The second response may contain new tool requests. Move the result-building and resend steps inside this condition:

```java
while (response.stopReason().map(BetaStopReason.TOOL_USE::equals).orElse(false)) {
    // build toolResults, append both messages, send again
}
```

**Add: output of the answer.** Text blocks come out through the same flat-map pattern:

```java
response.content().stream()
    .flatMap(contentBlock -> contentBlock.text().stream())
    .forEach(textBlock -> System.out.println(textBlock.text()));
```

**Question for the author.** Nothing here customizes how tools execute. If that remains true, the SDK's tool runner can replace this code, since it runs the tools and returns their results to Claude for you.